A systems administrator scripts everything in Microsoft's shell, on a Windows workstation and on a Mac laptop. She wants Claude Code to be able to use that shell on both machines.

Claude Code 2.1.111 began progressively rolling out a PowerShell tool on Windows. Because the rollout was gradual, an environment variable gives her control: `CLAUDE_CODE_USE_POWERSHELL_TOOL` opts in or out on Windows.

The Mac needs an explicit step. On Linux and macOS, the tool is enabled by setting the variable to `1`, and it requires `pwsh` to be on the PATH:

```bash
CLAUDE_CODE_USE_POWERSHELL_TOOL=1 claude
```

She should confirm that `pwsh` is on the laptop's PATH first, since the variable alone does not meet the requirement there.